No integration is required before a design team can get a critique, a handoff spec or a research synthesis from Claude. A written description of the design, a pasted screenshot or a pasted transcript is enough input. Connecting tools through MCP connectors, Figma being the main example, adds to that baseline, for instance with exact measurements and tokens for handoff specs. This pairing of "standalone" and "supercharged" applies to every command and skill in the Design plugin from `anthropics/knowledge-work-plugins`.